**Q: I believe a slash command in a Claude Code plugin can pick its own model. Is that true, and what do I write?**

That is correct. The frontmatter reference in `example-command.md`, from the example-plugin in the anthropics/claude-plugins-official repository, lists a `model` field that overrides the model used for the command. Frontmatter is the YAML block at the top of the command's Markdown file. The reference gives "haiku", "sonnet" and "opus" as example values. The example command itself does not set `model`; its own frontmatter contains only `description`, `argument-hint` and `allowed-tools`, so the field appears there in the reference list alone.